**Q: My dashboard counts `prefix_binding_mismatch` entries and pages me above a threshold. It's very noisy. Better approach?**

Alert on the first `prefix_binding_mismatch` entry in each conversation instead of the total. With preserved thinking in the Claude API, on models such as Claude Fable 5.2, one edit to an earlier turn invalidates every thinking block after it. The same stale block then fails again on every later request that replays it, so one break in a long conversation can yield many entries and a raw count overstates the damage. The first entry tells you that the conversation broke and at which turn, and those two things show whether a fix worked.